**Parallel threads in a multiagent session (Claude Managed Agents, beta)**

Threads are the isolated event streams in which the agents of a Claude Managed Agents multiagent session run, and they execute in parallel inside one container. When the coordinator delegates a piece of work, that piece starts in its own thread with a fresh context window. The searching and reading stay there. What returns to the coordinator is only the subagent's report, which keeps the coordinator's own context small.